**In Python, how do I avoid handling the same Claude Managed Agents event twice when I reattach to a session?**

Track event IDs in a set. With the Python SDK (Managed Agents is in beta), open the stream so that it starts buffering, list the history inside the block, and then filter:

```python
with client.beta.sessions.events.stream(session.id) as stream:
    history = client.beta.sessions.events.list(session.id)
    seen_event_ids = {past_event.id for past_event in history}

    for event in stream:
        if event.type == "event_start" or event.type == "event_delta":
            continue  # delta previews aren't enabled on this connection
        if event.id in seen_event_ids:
            continue
        seen_event_ids.add(event.id)
        if event.type == "session.status_idle":
            break
```

The `event_start` and `event_delta` types are skipped before the ID check. Each new ID then joins `seen_event_ids`, and your own handling goes after that line.